Inviting people, managing members or workspace members, handling API keys and reading rate-limit reports can't be done through the Admin API when the organization is on Claude Platform on AWS. The same goes for the two legacy reports on usage and cost, so spend history there comes from the usage and cost analytics endpoints (beta). Besides analytics, the endpoints that remain usable on AWS are those for workspaces, telemetry destinations and customer-managed encryption key (CMEK) external keys.